# Admin Note: The Merged Claude Experience on Team and Enterprise Plans

The new Claude experience removes the split between Claude Cowork and chat. Several of its conditions differ for organizations, and this note collects them.

**Availability.** Pro, Max, and Ultra plans receive the experience on web, desktop, and mobile. Team and Enterprise plans get it where Chat and Cowork unified is turned on.

**Older local tasks on Enterprise.** Cowork tasks that ran on a member's computer depend on two settings: Cowork must be on for that person's role, and it must be on for the organization. Should an admin disable Cowork for either one, those tasks still open, but as read-only.

**Computer use.** This capability lets Claude operate apps on a person's computer by clicking, typing, and navigating the screen, and it functions only while Claude Desktop is open. Pro, Max, and Ultra plans have it. On Team and Enterprise it is a beta that reaches organizations gradually, and an owner has to turn it on before it works.

**Permission defaults.** A setting in the message box decides how independently Claude acts for a whole conversation.

| Setting | Behavior | Default on |
|---|---|---|
| Auto | Continues without asking about each step; automated safety checks precede most actions | Pro, Max, Ultra, Team (rolling out) |
| Manual | Asks before actions; the user approves each one | Enterprise, except in the Cowork side panel in Chrome |

Members can change the setting at any time and can halt or redirect Claude while it works. For consequential work, such as sending messages or altering important files, they should stay close and review Claude's actions.